Ten turns into a Claude API session, a tutoring app decides that replies should become shorter. The obvious move, editing the `system` field, alters something the API has already received, and such an edit can restart the prompt cache. Leaving `system` untouched and adding the new instruction after the existing turns keeps the history append-only. The form designed for this is the mid-conversation system message, and it is the one to prefer over a rewrite when caching matters for latency.